`group.model` names the model that produced a row's usage or cost in Get Cost By Dimension (`GET /v1/organizations/analytics/cost`), a beta endpoint of the Claude API. The name has the same form that the `models[]` filter accepts, for example `claude-opus-5-5`. The field is null unless `model` is in `group_by[]`. On grouped rows it can also be null when the cost is not attributed to a specific model, as with code execution or some flat fees.